**Q: Can I turn on Claude Code for just one department, or is it all or nothing?**

You can limit it. Access gating in Claude Enterprise lets an admin determine which groups and custom roles can use products like Claude Code and Claude Cowork, rather than flipping an all-at-once switch for the whole company. Anthropic's August 2026 guide to cost visibility and control in Claude advises a staged rollout: start with one team, watch the results, and then expand department by department. Access gating is also the first of the three Claude Enterprise cost controls that Anthropic generally suggests working through, ahead of model controls and hard spend caps.